**When to skip the memory tool**

The memory tool in the Claude API persists an agent's notes in external storage so that knowledge carries across sessions. Skip it when every session of the agent should start fresh, because it would bring along cross-session state you don't want. A user-facing chatbot in which each conversation should be independent is one such case: it has no need for persistence between sessions. Like the other workload recommendations in the Claude Cookbook, this one is a hypothesis to test on your own agent.